# How to find your way around a Managed Agents turn in a trace

An `anthropic.session.turn` span, which the Claude API emits through OpenTelemetry, covers an agent's work on one session thread for one trigger. These steps locate what started the turn and what it did.

1. **Read the parent's name to identify a request trigger.**
   * `anthropic.sessions.create`: the request created the session with `initial_events`.
   * `anthropic.sessions.events.send`: the request sent an event such as `user.message`. When the turn read several messages, this span belongs to the first message's request.
   * `anthropic.sessions.update`: the request raised or removed the session budget, and the turn resumed.

2. **Climb to the application's side.** For send and update requests, the turn hangs from the API span, next to any MCP client spans. The Anthropic SDK's span for the same request is one level higher, with the API span as its child.

3. **Consider the triggers that aren't requests.** A parent that is itself an `anthropic.session.turn` span means that a turn on another thread, or that turn's reply, started this one. A retry after a `session.thread_status_rescheduled` event takes the parent of the retried turn's span, so the two are siblings. No parent at all points to another cause, such as the end of a workflow run, and the span begins a new trace.

4. **Expand the children to see the work.** Look for `anthropic.model_request` spans, an `anthropic.compaction` span per completed compaction, tool spans for tools that the API ran (some cases have none), and MCP client spans except those for tool calls. Turns that this turn or its reply started on other threads appear here too, as does an `anthropic.session.outcome_evaluation` span for each iteration of an outcome evaluation that the turn started.